**Design note: fixed retrieval tools or an open MCP surface for MongoDB**

*Context.* An agent on Claude Managed Agents, driven through the Python Anthropic SDK's `client.beta` surface, must search transactions in MongoDB Atlas. The Claude Cookbook's MongoDB Atlas recipe (June 22, 2026) describes three data paths.

*Path A, host-side custom tools.* Our backend runs each query with pymongo. The query set stays fixed and the secret stays with us, which makes this the safest default.

*Path B, in-sandbox pymongo.* The sandbox receives direct database access. It suits self-hosted sandboxes only, and ours is a cloud sandbox.

*Path C, self-hosted MCP server.* We would host the official MongoDB MCP (Model Context Protocol) server behind HTTPS and register it as an `mcp_toolset` with the standard Managed Agents MCP and vault wiring. The agent could then reach the full surface, including `find`, `aggregate` and `$vectorSearch`. The price is a server that we operate.

*Analysis.* Path C pays off when a fixed list of queries is too narrow. Our needs map onto the recipe's four aggregation-pipeline builders:

- Similar past cases: `build_vector_pipeline`, using `$vectorSearch`.
- Exact names and codes: `build_lexical_pipeline`, using `$search`.
- Both signals together: `build_rank_fusion_pipeline`, using `$rankFusion` for reciprocal rank fusion, which requires MongoDB 8.0+.
- Links between accounts: `build_graph_pipeline`, using `$graphLookup`.

*Decision.* Use Path A and expose these builders through custom tools. This matches the recipe's advice to stay on Path A when in doubt. We will reconsider Path C if the agent needs queries that these four patterns cannot express and we are prepared to run the server.